**If I set up Gong in Claude Tag, is Claude going to log into Gong as me? I'm the one doing the setup.**

No. The Gong connector in Claude Tag gives Claude a credential of its own, and Claude uses that credential when it pulls call summaries and deal context. It doesn't act through your Gong login or through the login of whichever teammate mentions @Claude in a channel. The credential is an access key and secret that a Gong technical admin generates. Gong ties that key to the admin who created it, so generate it from a dedicated admin account where possible, not from your everyday personal account.